Two keys in the config.toml of the now-closed Claude Science desktop app could be silently ignored: if either appeared after a bracketed line like `[update]`, the app skipped it without displaying any message. Correcting the placement carried a risk for one of them, since lifting the data-folder line to the top left existing work where it was, and members might lose sight of it in the app. The keys affected were `data_dir` and `disable_telemetry`, and both worked only above the file's first square-bracket line.